Some files beside a bicycle-repair shop's parts-lookup agent were written from scratch by its developer, and others came with the server and were later modified. With an update coming, she asks which of them can simply be copied forward.

A Docker Compose upgrade of self-hosted Claude Managed Agents treats the two groups differently. Files that she added to the old Compose directory are copied into the new one, and in her own Compose files she checks that relative paths still resolve from the new location. The settings files `.env` and `compose.config.yaml` are copied as well, after `keep-names.sh` has run.

Any other file that came from the old archive and was edited is not copied. She makes the same edits again in the new release's version, because the old copy would discard the changes that the new release made.